# Decision guide: which rates can price a job in quote-build

Claude for Manufacturing, a plugin from Anthropic, includes a `quote-build` skill that prices make-to-order jobs. How it treats a rate, such as labor or burden, depends on the state of that rate.

**Is the rate confirmed?** A confirmed rate is one the rates file records as given by a named person on a date and approved at onboarding. It is the plant's number just as much as a value set in an `MFG_*` environment variable. It prices the job with no placeholder label, is cited on the internal cost sheet as *plant profile, confirmed by <name> on <date>*, and stays off the assumptions and gaps lists.

**Is it a placeholder?** A marked placeholder that the plant recorded at onboarding in the `## Plant context` block, with its assumption, also prices the job. Each affected line and the whole cost sheet carry the label "placeholder rate — not confirmed". The assumptions list names the placeholder, and the gaps list names it without giving its value.

**Is it missing?** The skill tells Claude to build the cost as far as it can, then name the missing rate and the lines it blocks. No unit price and no job-quantity total may appear. Work the rates do not touch still gets done: material at the price paid on a named, dated purchase order, the setup amortization structure at each quantity with dollar values blocked, outside processing and tooling where sourced, and the date check against shop load. Either of two routes sets the rate: saying "update our labour rate" records it on the plant's rates page, or `MFG_LABOR_RATE` / `MFG_BURDEN_RATE` can be set in the environment.

**Would the model have to supply it?** A plausible substitute, a benchmark figure or a looked-up rate is refused.